The Python setup in the Claude Cookbook recipe "Building a moderation filter with Claude" (published March 3, 2024) installs the `anthropic` SDK, imports the `Anthropic` class, creates a client, and stores the model ID `claude-haiku-5-5` in a constant named `MODEL_NAME`. The recipe's later moderation requests use this client and this constant.

```python
%pip install anthropic

from anthropic import Anthropic

client = Anthropic()
MODEL_NAME = "claude-haiku-5-5"
```